**Q: How can I guard against a Claude stream going silent halfway in PHP, and will my `APIConnectionException` handler pick that up?**

On `createStream()` in the Claude API PHP SDK, Guzzle's `'timeout'` covers only the wait for the response to begin. To bound a stall after that point, also set `'read_timeout'` on the Guzzle client. For a single request, that client goes in `requestOptions:` as `'streamingTransporter'`:

```php
use GuzzleHttp\Client as GuzzleClient;

$requestOptions = [
    'streamingTransporter' => new GuzzleClient([
        'timeout' => 5.0,
        'stream' => true,
        'read_timeout' => 15.0,  // choose your own limit
    ]),
];
```

Don't rely on your existing handler for this case. The error from a read timeout comes from the HTTP client, not from the SDK, so the code that consumes the stream has to handle it separately.